Teaching AI Fluency, a Claude Academy course for educators, is the result of a long partnership between Anthropic and two professors: Rick Dakan from Ringling College of Art and Design and Joseph Feller from University College Cork. The course is based on The AI Fluency Framework by Dakan and Feller.